**Q: My two predictors disagree on most Binder Gauntlet candidates, and an earlier panel was basically one bundle thirty times. How should I select?**

Both symptoms appear in the guide for Binder Gauntlet, the binder-design skill in anthropics/life-sciences. It notes that single-sequence and alignment-based structure predictors often disagree, and that ranking on score alone can produce a panel of 30 near-identical bundles.

For the disagreement, keep only candidates that both predictors accept in the design pose, and report the disagreement rate. For the lack of variety, ask for clustering by backbone shape with a cap per cluster, and ask Claude to state the number of distinct clusters. The held-out check, which uses a predictor kept out of the in-session screen, decides.